"Unreal Versioning and Compatibility" is a reference file in the partner-built Zoom plugin for Claude, found in the anthropics/knowledge-work-plugins GitHub repository. The first item in its list of compatibility practices concerns order of work: a developer should validate Unreal Engine version compatibility before integrating the Zoom Meeting SDK. Its wording is "Validate Unreal engine version compatibility before SDK integration." The same file noted that the local package it observed, `v6.1.5.43366`, was paired with `UE v5.4.3`.